A junior consultant has been told by her partner that any market claim in a client deck must be traceable. She would like to type questions in plain English and get answers, but she needs to know where each answer comes from before she repeats it.

The Euromonitor Passport connector for Claude fits both needs. It takes market questions in natural language and grounds its answers in Passport's proprietary data and expert analysis, meaning Euromonitor International's own figures and research. Those answers come with traceable citations, references that point to the Passport material behind them, so she can verify each insight at its origin. In practice she asks Claude her question with the connector enabled, reads the sourced answer, and checks the cited Passport material before it goes on a slide.